`--base-url` is the flag, and `ANTHROPIC_BASE_URL` the environment variable, for directing the Claude Platform `ant` CLI to an API host other than its usual one. The variable has an exception. In the latest version of `ant`, a command that passes `--profile` (which selects a named, saved CLI configuration) ignores `ANTHROPIC_BASE_URL`, provided that no key or token is piped to the command. The `--base-url` flag is still honored in that case.